Can the 50 percent batch discount on Claude Platform be obtained by batching Managed Agents work? It cannot, because batch processing is unavailable for Managed Agents. A developer who wants asynchronous bulk processing at that discount has to express the job as Messages API requests and submit them to the Message Batches API, which runs on the Claude API, Claude Platform on AWS, and Claude Models on Google Cloud (Anthropic managed).